**Decision guide: what belongs in `allowedProviders` with a Claude apps gateway**

`allowedProviders` is a list in Claude Code's `managed-settings.json`. Organizations that run a Claude apps gateway use it to restrict where sessions may connect. Four questions settle its contents.

**Should Claude Code sessions outside the gateway be refused?** If so, put `"allowedProviders": ["gateway"]` next to the login keys `forceLoginMethod` and `forceLoginGatewayUrl`. Claude Code then refuses sessions that aren't on the gateway that `forceLoginGatewayUrl` names. This needs Claude Code v2.1.285 or later. The machine that hosts the gateway is an exception: leave the key off it, because `claude gateway` refuses to run when the key is present.

**Do people on these devices use Claude Desktop?** Once the key is set, Claude Desktop's Cowork and Code tab sessions must match the list too. The right entries depend on how Desktop is signed in.

**Is Claude Desktop signed in through the gateway?** Check the user's gateway policy.

- If the policy delivers settings under the `code` key, Cowork and Code tab sessions already count as `"gateway"`, and no extra entry is needed.
- For all other users, add `"customEndpoint"` to the list and pin the gateway's URL as `ANTHROPIC_BASE_URL` in the `env` block of `managed-settings.json`.

**Is Claude Desktop signed in to claude.ai?** Adding `"anthropic"` to the list keeps Cowork working. That entry has a wider effect, because it also allows Claude Code sessions that connect directly to Anthropic. An administrator who adds it for Cowork's sake accepts those direct sessions as well.